What can be changed per fallback model on the Claude API is limited. With the server-side fallback beta, an entry picks its `model` and may set `thinking`, `speed`, `output_config` and `max_tokens`. A field that only the request can set has to be deleted from the entry. Leaving it in the `fallbacks` list triggers a 400 error that starts "fallbacks.{index}: '{field}' is not a supported field".